A caterer needs delivery quotes from five suppliers. Each one has a website with a request form, and she is tired of typing the same order details five times.

Browsing in the unified Claude experience, where chat and Claude Cowork share one conversation, handles this. Claude can open sites, read pages, click, and fill in forms. It does so in one of two browsers: the browser built into Claude Desktop, or her own Chrome browser through Claude in Chrome.

She gives Claude the five links and her order details, and asks it to read each supplier's page and fill in the quote form. If the task uses the built-in browser, she must keep Claude Desktop open, because Claude reaches that browser only while the desktop app is running.